Ten tools come with one regulatory research plugin for Claude, and six of them share the prefix `rhizome_conversation_`: `rhizome_conversation_message`, `rhizome_conversation_wait`, `rhizome_conversation_read`, `rhizome_conversation_list`, `rhizome_conversation_display` and `rhizome_conversation_stop`. The remaining four are `rhizome_search`, `rhizome_dataset_list`, `rhizome_document_read` and `get_rhizome_conversation`. This tool set is shown on the Claude Marketplace page, on claude.com, for the Rhizome AI plugin.